Display resolution for the Claude API computer use tool is chosen by the application when it sets up the screen that Claude controls. The recommendations are:

- General desktop tasks: 1024x768 or 1280x720.
- Web applications: 1280x800 or 1366x768.

Resolutions above 1920x1080 are best avoided, because they can cause performance issues. An application that does run at a higher resolution needs to make sure that the coordinates Claude returns are scaled accurately before mouse actions are carried out.